`phone:read:admin` is a classic Zoom OAuth scope whose associated APIs include reporting and call quality data for Zoom Phone. Per the Classic OAuth Scopes reference in the partner-built Zoom plugin in Anthropic's knowledge-work-plugins repository, this permission covers Get call charges usage report, Get SMS/MMS charges usage report, Get fax charges usage report, Get operation logs report, Get call QoS, List past call metrics, List call queue analytics and List an account's inbound blocked statistics.